**The `anthropic-beta` header when a server sits behind an MCP tunnel**

The `anthropic-beta` header on a Messages API request follows the standard MCP connector format when the Model Context Protocol (MCP) server is tunneled; `mcp-client-2025-11-20` is one such value. The request body is standard too, so the server goes into `mcp_servers` like any remote MCP server, and `url` is the only tunnel-specific field. The Tunnels API has a beta of its own, `mcp-tunnels-2026-06-22`. MCP tunnels on Claude Platform are in research preview.